**A manual change that doesn't stick**

Devon administers accounts for a state transportation office. Last week he took a contractor off her seat, and today she has one again. He also lowered a colleague's admin rights, and those came back too. Nobody on his team admits to touching either account.

The likely cause is directory provisioning. In Claude for Government, when an organization's directory provisions a user, provisioning can overwrite a role or seat tier that an owner sets on the **Users** page of the organization admin portal. That includes **Unassigned**, the setting that leaves a user without a seat tier. For users the directory provisions, Devon should treat edits on the Users page as open to being overwritten, and check what his directory controls before repeating the change by hand.